A QA lead named Oluwaseun tests a desktop product on a Windows machine that he reaches over SSH from Claude Desktop. Since last week every Code session there fails to start, while his colleagues' sessions on Linux servers work fine.

The cause is his organization's setting of `sshHostSandboxUnavailable` to `refuse`. That Claude Desktop key stops SSH sessions on hosts where the sandbox from the policy can't start, and Claude Code reports no sandbox on Windows. Sessions on Windows hosts therefore don't start. The exceptions are the cases where sessions still run under `refuse`, for instance a configuration that asks for no sandbox, with `allowedEgressHosts` containing `*` and `allowedWorkspaceFolders` unset. Where the policy does ask for a sandbox, the fix is to use a macOS or Linux host whose sandbox works.